The main loop of a Claude API agent should run on one model for the whole session. The reason is prompt caching: switching models mid-session invalidates the cache. When a sub-task fits a cheaper model, the agent spawns a subagent on that model and delegates the sub-task to it. The main loop's model never changes under this arrangement, so the delegation does not cost it the cached prefix.